Starting workflow runs and defining subagents on the fly are the two abilities that separate the `multiagent` types in Claude Managed Agents (beta). A workflow is a program that runs many agents in the background and combines their results. An agent that needs either ability must use `multiagent_20261001`, because the `coordinator` type allows neither. Delegating to a listed set of subagents and consulting an advisor model work under both types, and the API accepts both. Amazon Bedrock is an exception: it takes `coordinator` alone and offers no advisor models.